**Q: How do I safely show a Zoom Video SDK preview frame in a WinForms PictureBox from the event handler?**

Marshal the event to the UI thread first; the Zoom plugin's WinForms guide (anthropics/knowledge-work-plugins) says this is a must. Its `OnPreviewVideo` handler checks `InvokeRequired`. When that is true, the handler re-invokes itself with `BeginInvoke` and returns. Once on the UI thread, it disposes the previous image and sets the PictureBox's `Image` to `e.Frame`, the bitmap delivered in `VideoFrameEventArgs`.

```csharp
private void OnPreviewVideo(object sender, VideoFrameEventArgs e) {
    if (InvokeRequired) {
        BeginInvoke(new Action(() => OnPreviewVideo(sender, e)));
        return;
    }

    _selfVideoPanel.Image?.Dispose();
    _selfVideoPanel.Image = e.Frame;
}
```

`_selfVideoPanel` is the PictureBox that displays the preview.